**Where can I learn to spend less on workflows with lots of tool calls?**

*Our Messages API workflow leans on tools at nearly every step, and I've been asked to bring the bill down. Is cost covered in any official training?*

It is. The Claude Academy course "Tool use with the Messages API" sets aside a group named "Costs of tool-heavy requests", and that group has a single lesson: "Cut the cost of tool-heavy workflows". In the course order it comes after the lessons on code execution, web search and computer use, and it is the last lesson before the course quiz. The course is on academy.claude.com.